A consultant who builds Claude apps for several clients is registering a bakery chain's S3 bucket. Her browser is still signed in to a different client's Anthropic organization.

She needs to switch first. With customer-owned storage on Amazon S3, part of Enterprise Frontier Safeguards (EFS, in beta) on Claude Platform, the IAM roles that give Anthropic access accept only one organization's ID. The connection must be made from the Anthropic organization whose workspaces will use the bucket, and an Organization Admin does it.

In the Claude Console, the steps are:

1. Open the **Data retention** page.
2. Select **Organization** at the top.
3. Under **Storage destinations**, click **Connect storage**. If the dialog was already started, click **Finish setup** instead.

A storage destination is the Claude Console's record of the bucket.